# Timeline of one @mention through the Slack × Claude Managed Agents bridge

This sequence follows a single message through the bridge in `managed-agents/slack` of Anthropic's claude-quickstarts repository.

**Within the first 3 seconds.** Slack delivers the mention and will retry it unless a 2xx comes back inside that window. The bridge cannot wait for the agent, so it checks Slack's signature, discards repeats by `event_id`, launches `kickoffAgentSession()` without awaiting the result, and responds 204.

**At kickoff.** The new session is given `metadata: {slack_channel, slack_thread_ts, slack_team}`, the only record of where the answer belongs. `src/agent.ts` also stores `slack_route_sig`, an HMAC (a keyed signature) over the session ID, channel and thread. Its key is a secret derived from `SLACK_SIGNING_SECRET`, which never leaves the bridge.

**When the session idles.** Anthropic's webhook arrives with just a session ID. The bridge retrieves the session and reads the routing keys back, needing no stored mapping.

**Before any post.** `src/managed-agents-webhook.ts` recomputes the signature and compares it in constant time. Including the session ID matters here: people able to forge metadata can also read it, and a signature covering only the route could be copied onto another session.

**On delivery.** The bridge calls `chat.postMessage` on the recorded thread.

**After the outcome is settled.** Once the reply is delivered, or the bridge has decided it never will be, `slack_route_sig` is deleted from the metadata and later idles for that session are refused. The signature is single-use because anyone with workspace credentials can message a signed session again, and its next idle would post their text into the channel. A retryable failure is the exception: the signature stays so that the retry can still verify.